# Leaks on research preview MCP tunnels

Research preview MCP tunnels in claude.ai have their own leak procedures, separate from the token replacement used on other Claude Enterprise tunnels. An Owner (Owner or Primary Owner) opens the tunnel's page from **Organization settings > Tunnels**. What selects the procedure is the banner or the token shown there. The **Beta** badge doesn't select it.

One procedure applies when the banner reads "This is a beta tunnel." Another applies when the page says "Use connect tokens for this tunnel" or shows a **Beta token**.

Organizations that lack access to MCP tunnels see neither a banner nor a **Beta token**. Their page has a **Tunnel token**, and the available action settles the choice. A token whose value can be shown leads to the "This is a beta tunnel" procedure. A token that can only be rotated leads to the **Beta token** procedure.

## The "This is a beta tunnel" procedure

After any leak, access is cut off by three Owner actions in a fixed order, followed by a notification:

1. On the **Tunnels** page, each active Tunnels API key is revoked with **Manage keys** under **Tunnels API**.
2. In **Organization settings > Connectors**, every custom connector that points at the tunnel domain is removed.
3. The tunnel is archived. Archiving is permanent.
4. The organization contacts its Anthropic account team.

The last step has an addition for pages that showed no banner. That organization also requests access to MCP tunnels, because setting up a new tunnel requires it. Further steps complete the response when a private key, cluster, host, or Owner's account could be exposed.